**`stop_reason` in a Claude API agent loop**

`stop_reason` is the response field that an agent loop switches on after every Claude API call. With `tool_use`, run the requested tools and loop again. With `end_turn`, Claude is done, so print the final text and exit. Every other value, `max_tokens` and `refusal` among them, must end the loop too. In Python, with `response` as the return value of `client.messages.create`, the branching looks like this:

```python
while True:
    response = client.messages.create(
        model="claude-sonnet-5",
        max_tokens=1024,
        tools=tools,
        messages=messages,
    )
    if response.stop_reason == "end_turn":
        # print the final text here
        break
    elif response.stop_reason == "tool_use":
        # run the tools, append to messages, loop again
        ...
    else:
        print(f"Stopped early: {response.stop_reason}")
        break
```